**Questions and answers: lookup, delegation and memory in the Agent SDK Workshop**

The guided demo in the Agent SDK Workshop (anthropics/agent-sdk-workshop) adds abilities to one agent through toggles in `config.py`. Each toggle maps to primitives of the Claude Agent SDK for Python.

**Which primitives let an agent hand work to specialists?**
`AgentDefinition` and the `Task` tool do. The demo switches them on at stage 2 with `ENABLE_SUBAGENTS`, after which the agent delegates to specialists.

**What makes the agent remember after it is restarted?**
Memory across restarts comes from `hooks` working with a persistence tool. The toggle is `ENABLE_MEMORY`, and it defines stage 3, the last stage of the demo.

**Are `hooks` the whole memory mechanism in the demo?**
No. Stage 3 uses two pieces, `hooks` plus a persistence tool.

**How do I wipe what the agent has remembered?**
Run the reset command, which clears all memory files and gives you a fresh start:

```bash
./workshop reset
```

On Windows, the workshop command takes a `python` prefix, so this becomes `python workshop reset`.

**Where do `@tool` and `mcp_servers` fit?**
Those belong to stage 1, one step before delegation. `ENABLE_TOOLS` uses them so that the agent is able to look things up.

**How can I keep the toggles straight?**
Read them in stage order: `ENABLE_TOOLS` is stage 1, `ENABLE_SUBAGENTS` is stage 2 and `ENABLE_MEMORY` is stage 3.